**Turning Vim editing on or off in Claude Code**

Claude Code offers two editing modes, Vim and Normal, and the switch between them is found under `/config` → Editor mode. Anyone who remembers a dedicated slash command for Vim is thinking of `/vim`, which Claude Code dropped in version 2.1.92. From that version on, the Editor mode setting is the place to toggle it.